**After I end orchestration mode, should I remove the Workflow tool from my Claude API requests?**

*I assumed "off" meant loading a different tool set.*

Leave it in place. In Anthropic's orchestration mode example, Workflow is the tool that splits a task across parallel subagents, and the same tool stays when the mode ends. What changes is the rule that governs it: standing permission lapses and the tool goes back to per-request opt-in. The Python example signals the change with one mid-conversation system message, sent a single time when the mode is switched off:

```python
MODE_EXIT = (
    "Orchestration mode is off. The Workflow tool's standard opt-in rule applies again."
)
```

Sending it this way requires a model and platform that support mid-conversation system messages.